**Deleted files, same full drive**

An accountant deleted a pile of Claude's old working files, yet her Windows laptop shows no more free space than before. Tomas, who budgets hardware and backups for the practice, had assumed that cleanup would return it.

In Claude Desktop on third-party (3P) deployments, those files sit on a per-user disk sized by `workspaceVmDiskSizeGB` (10 to 100 GB, 10 when unset, since 19.9903.0). Deleting files may not free space on the device. On Windows with under 20 GB free, restarting Claude a few times can free it, so that is the accountant's first step if her drive is below that mark. With under 5 GB free, the app may clear idle tasks' caches and old temporary files.

For planning, Tomas should allow for the full configured size on every device and in backups: a setting of 30 means reserving 30 GB per user.